**I want a nightly agent run with a spending cap. Using Claude Managed Agents through Amazon Bedrock, can I just set up a scheduled deployment and attach a budget?**

Both features are missing from the Amazon Bedrock beta of Claude Managed Agents, and each has a substitute.

For the schedule, use Amazon EventBridge Scheduler. It can start sessions on a schedule, which replaces scheduled deployments for your nightly run.

For spending, session budgets aren't available. Have your application track the `usage` field of each session instead. In the C# and Go SDKs that field is spelled `Usage`.